**Q: "Best Practices for Government: IT Modernization with Claude" is pitched at private companies replacing old software, right?**

No. Anthropic's on-demand webinar by that title is meant for the U.S. public sector, specifically CIOs (chief information officers) and the leaders responsible for IT modernization at those organizations. Its premise is that government teams run services people count on, often on systems that are decades old. The listed topics are four: where to start, how to keep your team in control, how to modernize securely, and what's new from Claude for the public sector.